At a design agency where staff sign in with their Google Workspace accounts, the IT administrator did not want to write the gateway's settings from a blank file. The Claude Gateway on Google Cloud example has a template for this. In `examples/gateway/gcp` of the anthropics/claude-code repository, `gateway.yaml.example` is a gateway config template described as GCP-shaped.

Two choices give it that shape. Its upstream is Agent Platform, formerly Vertex AI, and its identity provider (IdP) is Google Workspace. The second choice matched the agency's existing sign-in, so the administrator could begin from `gateway.yaml.example` instead of starting empty. The file is still a template inside a working example, not a supported production deployment, and she had to adapt it to the agency's own environment.